A university's computing service is about to stop Claude Desktop Code sessions from running on lab machines. Its list of remote servers is alphabetical, so the top item is a machine that only one research group can log in to. Chidi, the administrator, wonders whether order matters.

It does. When `disableDesktopLocalSessions` is set to `true` and connections are pre-configured with `sshConfigs`, Claude Desktop selects the first entry for a user who hasn't selected a connection or added one in the app. Chidi should make that first entry a host that `sshHostAllowlist` allows and that all of these users can use.

He also needs to look in two places. Entries from Claude Code's managed settings come before those in the Claude Desktop configuration, so if Claude Code's settings list any connection, the first of those is the one to get right.